An automation consultant has confirmed that a client's reports exist but is unsure which call starts each export. One of them also needs a date window.

In the TRES MCP GraphQL API, as the tres-report-advisor skill in the TRES Finance plugin for Claude Code lays out, the answer comes from the report's `entitiesType`, which `availableReportTypes` returns. Reports whose type is `ASSETS`, `BALANCE` or `HISTORICAL_BALANCE` go through the `organizationBalance` export. A `LEDGER` report goes through the `transaction` export, which accepts `timestamp_Gte` and `timestamp_Lte` for bounding the time range. Types `ACCOUNTS` and `GENERAL` use the `internalAccount` export. If the client's dated report turns out to be `LEDGER`, the consultant sets those two timestamp parameters on the `transaction` export.